A product manager at a customer-support software company is sketching a roadmap. Her customers talk to people through Zoom meetings, phone calls and a contact center, and she wants to know whether one streaming client could serve all of them or whether each needs its own.

The RTMS webhooks reference in the partner-built Zoom plugin (anthropics/knowledge-work-plugins) lists five products that support RTMS: Zoom Meetings, Zoom Webinars, Zoom Video SDK, Zoom Contact Center and Zoom Phone. They differ in their webhook event names, the identifier in the payload and the app type they need. According to the reference, though, "Once connected, the WebSocket protocol is identical across all products." The product-specific work sits in setup and in handling the start event, while the WebSocket exchange after connecting is the same for all five.